Helene reviews a proposal to let an agent call its tools in a loop from code. The agent has one tool that reads order history and another that issues refunds, and today a staff member approves each refund.

The proposal describes Programmatic Tool Calling (PTC) in the Claude API, where Claude writes code that calls tools within the code execution environment instead of making a round trip through the model for each invocation. One of the conditions under which PTC is most beneficial is that the tools are safe for programmatic, repeated execution without human oversight. Helene can put that question to each tool. If reading order history can run many times unattended, it meets the condition. The refund tool, which her team wants a person to approve every time, does not.